# Troubleshooting MCP prompts in Claude Code

A prompt is a saved message offered by an MCP server, and an argument is a value typed after it. The entries below use a prompt named `book_team_meeting`, which takes a required argument `day` and asks Claude to book a room on that date.

**A newly added prompt isn't in the list.**
Start a new Claude Code session after adding a prompt to the server. Then type `/` and pick the prompt from the list of commands.

**The entry is hard to find.**
Look for the server's name first. The entry reads `/rooms:book_team_meeting (MCP)` when the server was given the name `rooms` on being connected to Claude Code. A server connected under another name shows that name before the colon.

**Claude Code says that `day` is missing.**
The prompt was submitted without its required argument, so Claude Code declined to run it. Submit it again with a date after the name:

```plaintext
/mcp__rooms__book_team_meeting 2027-03-01
```

**The message asks for a room on "next".**
The value contained a space and had no quotes around it:

```plaintext
/mcp__rooms__book_team_meeting next Monday
```

Claude Code breaks the text after the prompt at every space. In this command the prompt receives only `next`, while `Monday` is discarded and no warning appears. The resulting message names "next" as the day, which isn't a date. Put quotes around any value that includes a space, or type a value without one, such as `2027-03-01`.

The last two problems differ in visibility: an absent argument stops the prompt with a reply, while an unquoted space lets it run with a shortened value.